Everyone who takes part in Anthropic's K-12 teacher skills project is promised a welcoming and respectful environment. A participant's level of experience makes no difference to that promise, and neither do age, race, ethnicity, nationality, religion, disability, body size, personal appearance, gender identity and expression, or sexual identity and orientation. The commitment appears under the heading "Our commitment" in CODE_OF_CONDUCT.md, the Code of Conduct of the GitHub repository anthropics/k12-teacher-skills.